**Q: Why does Claude Code ask me to confirm when I change model or effort halfway through a conversation?**

Both changes throw away the prompt cache, the saved state that lets the server skip reprocessing the unchanged beginning of a request. Lydia Hallie's August 14, 2026 article on Claude Code sessions explains that every model has its own cache. After `/model`, the next turn prefills (processes as input) the entire conversation again at full price. That includes opusplan, which switches models every time you go in or out of plan mode. The effort level, which controls how much thinking the model does per turn, is also part of what the cache is keyed on, so `/effort` has the same effect. That cost is the reason both commands ask for confirmation mid-conversation.